**Setup token exposure on a Claude Enterprise MCP tunnel**

A setup token gives whoever holds it the ability to add or revoke a certificate authority (CA) on the tunnel, and that lasts until the token is revoked or expires. With the **Setup token** certificate option, which relies on the beta tunnel certificate API, ask an Owner (Owner or Primary Owner) to revoke it as soon as setup passes. The control is under **Setup tokens** on the tunnel's page in claude.ai. The running install and its certificate renewals work without the token.